A game studio has shipped a title and wants to freeze the notes its level-design agent collected. So far the developer's workaround has been a message in team chat asking everyone to stop using them, which people forget.

Archiving enforces the freeze. The notes live in a Claude Managed Agents memory store, the beta feature that keeps agent knowledge between sessions. Once archived, a store is read-only and can no longer be attached to new sessions. The Python call, with `store` as the finished game's store:

```python
client.beta.memory_stores.archive(store.id)
```

She should confirm first that no future session needs the store attached, such as one working on an expansion pack. Archiving goes in one direction only, and no unarchive operation exists. The store also drops out of default store listings and appears only when `include_archived` is `true`.